**Q:** I went looking for the implementation of `AnthropicOkHttpClientAsync` inside `anthropic-java`, since that's what I installed, and figured all the real code lives there. Am I looking in the wrong place?

**A:** You are. In the Anthropic Java SDK, `anthropic-java` contains no logic of its own. It depends on two other artifacts, `anthropic-java-core` and `anthropic-java-client-okhttp`, and exposes the APIs of both, which is why their classes are usable after you add that single dependency. The class you want comes from `anthropic-java-client-okhttp`. That artifact is the one that depends on OkHttp, and it exposes both `AnthropicOkHttpClient` and its asynchronous counterpart, `AnthropicOkHttpClientAsync`.